**I tried calling `allowPackageManagers` directly on `EnvironmentCreateParams.builder()` in Java. How are the builders for a Claude Managed Agents environment supposed to nest?**

That setting belongs to the innermost of three builders. In the Anthropic Java SDK, `EnvironmentCreateParams` takes a name and a config. The config is a `BetaCloudConfigParams` for a cloud environment, and its `networking` value is a `BetaLimitedNetworkParams` for limited networking. Both `allowPackageManagers` and `allowMcpServers` are set on that last builder:

```java
var environment = client.beta().environments().create(EnvironmentCreateParams.builder()
    .name("my-dev-env")
    .config(BetaCloudConfigParams.builder()
        .networking(BetaLimitedNetworkParams.builder()
            .allowPackageManagers(true)
            .allowMcpServers(true)
            .build())
        .build())
    .build());
```

In-code creation is for when you must provision programmatically. The recommended alternative is a version-controlled environment file synced with the Anthropic CLI command `ant apply`.